# Help desk answers: Claude Desktop on devices connected to Claude for Government

**"I only see the claude.ai sign-in."** The agency's configuration has not reached the app. A correctly configured device offers **Sign in with your organization**, and it hides the claude.ai option when the configuration profile sets `disableDeploymentModeChooser` to true. If the profile changed while Claude Desktop was open, ask the user to quit it fully, from the menu bar or system tray as well, and reopen it, since managed configuration is read at launch.

**"The configuration window won't let me change anything."** That is expected on a managed device, where the window is read-only and carries a banner noting that the organization manages the configuration. Developer mode leaves it read-only. The opposite case is the one to escalate: an editable window on a device that received the profile means no recognized key reached the app, even when the management console marks the profile as delivered.

**"My team needs a different connection."** Route the request to the device administrators. They can scope another profile to the team's devices, or leave those devices without one and configure each machine individually.

**"My Mac says: An update is ready to install. Claude is trying to add a new helper tool."** macOS can ask a user who isn't an administrator for an administrator's credentials before a Claude Desktop update installs. The user may click **Cancel** and carry on, and will be asked again later.

**"Claude says it needs an administrator to update."** Claude Desktop 18.57950.0 or later can show **Claude needs an administrator to update** or **Update with admin password** first. The macOS credentials request appears after the user starts the update from that message.